An educator who wants coursework that both builds students' skill in collaborating with AI and gives evidence of that skill needs assignments that do two jobs at once. Claude Academy addresses this need in its Teaching AI Fluency course, where developing and demonstrating AI Fluency through assignments is the focus of the lesson titled "Designing assignments for AI Fluency."